**Q: An old script I inherited builds its prompts with `anthropic.HUMAN_PROMPT` and `anthropic.AI_PROMPT`. I assume they were just renamed in v1 of the Python SDK. What are the new names?**

They weren't renamed. Version 1 of the Anthropic Python SDK removed both constants and offers no replacement constant. They belonged to the legacy Text Completions API, which was removed in the same release: `client.completions.create()` (the `/v1/complete` endpoint) and its `Completion` and `CompletionCreateParams` types are gone too.

The fix is to move the script to `client.messages.create()`. Every current model is served through the Messages API, which has been the recommended interface since 2023.